**Where Claude Code managed settings are enforced for Claude for Government**

Claude Code's managed settings for Claude for Government (early access) are enforced from three kinds of location only: a system file, a macOS configuration profile, or a machine-level Windows policy. An administrator therefore needs the ability to place a system-level file or policy on each device. Values that a user gives the same keys in their own settings cannot override the managed ones.